An animation studio uses Claude Models on Google Cloud (Anthropic managed) for an internal storyboard-notes tool. An admin wants the studio's own staff, rather than Anthropic's, to review flagged cases in one workspace, and treats it as a toggle to try for a week.

Part of that change is permanent. Turning off Anthropic Human Review for a workspace turns on Access Transparency there, which records Anthropic personnel access to the data it covers and can't be turned off again. On Claude Platform and on Claude Models on Google Cloud (Anthropic managed), it turns on for one workspace at a time through any of three actions: turning on Enterprise Frontier Safeguards (EFS, in beta), attaching a customer-managed key, or turning off Anthropic Human Review. A company that offers EFS to its customers has different rules in the organization carrying customers' traffic.